**Changing one tag without resending the rest**

To move a claude.ai project to another `cost_code` while keeping its `team`, send only `cost_code`; tags left out of the request stay as they are. When several tags travel together, a refusal of one means none is applied. The full set of tags comes back in the `tags` map of a `project_tags` object, next to `claude_project_id`. This is how `projects.tags.update` in the Python SDK behaves in the beta Admin API for Claude Enterprise:

```python
import anthropic

client = anthropic.Anthropic()

client.beta.organization.apps.projects.tags.update(
    "claude_proj_01KGp4eZNug9ri4kE35RSppq",
    tags={"cost_code": "CC-2075"},
)
```